Wanting reliable answers, the builder of a Claude-powered flight-delay compensation checker ended the prompt with two short lines: "verify twice" and "be maximally thorough." They add only five words, yet traces show the same record fetched again and tools called for details nobody needs.

Both lines are action-triggering instructions, the expensive kind of pattern in Claude prompts. In measured evals, "verify twice" added 48% to per-case cost through duplicate lookups and re-deliberation. "Be maximally thorough" added 39% through unneeded tool calls. Together the two cost roughly twice as much as all other measured cost-adding patterns combined.

These lines should top the builder's audit list, ahead of any long passage. Each can be tested on the checker's eval, one change per round, watching both cost and quality. The percentages indicate what to anticipate and must be re-measured on this app.